Each Monday, a bookkeeping agent for a small bakery has to be told again which flour vendor invoices quarterly and how tips are categorized. The developer's workaround is a text file of reminders pasted into the opening message of every session.

A memory store in Claude Managed Agents (beta) replaces that file. It is persistent memory, scoped to the workspace, that survives across sessions. The store is attached by adding an entry to `resources[]` in the request that creates the session (`client.beta.sessions.create` in Python and TypeScript):

```json
{"resources": [{"type": "memory_store", "memory_store_id": "..."}]}
```

Timing matters: a memory store can be attached at session creation only, never to a session that already exists. The bakery's backend therefore needs the store's ID before it opens Monday's session. Session calls use the `managed-agents-2026-04-01` beta header, while memory store endpoints use `agent-memory-2026-07-22`; the SDKs set both appropriately.